# Money and Quantities: Two Tabs Compared

The datapack-builder skill in Anthropic's Investment Banking plugin (financial-services GitHub repository) has Claude build Excel data packs for investment committees. Two of its tabs contain mostly numbers but follow different rules: Tab 2, Historical Financials, and Tab 5, Operating Metrics.

| | Tab 2: Historical Financials | Tab 5: Operating Metrics |
|---|---|---|
| Purpose | Complete profit and loss history | Non-financial KPIs (key performance indicators) and operational data |
| Contents | Revenue by segment or product line; cost of goods sold or cost of revenue; gross profit and gross margin %; operating expenses (S&M, R&D, G&A); EBITDA and Adjusted EBITDA; D&A, interest and taxes; net income | Unit volumes, customer counts, locations; revenue per employee, per store or per unit; capacity utilization; market share; retention or churn rates; industry-specific KPIs |
| Units | $ millions or $ thousands, stated at the top | Customers, employees, stores, square feet and similar, clearly specified |
| Number style | Accounting format | Whole numbers with commas; rates as percentages |
| Alignment | Right | Right |

S&M stands for sales and marketing, R&D for research and development, G&A for general and administrative, and D&A for depreciation and amortization. EBITDA is earnings before interest, taxes, depreciation and amortization.

On Historical Financials, years run across the columns in text format, such as 2020, 2021, 2022. Subtotals get a single underline above them, and net income gets a double underline below.

What belongs on Operating Metrics depends on the industry. The skill labels one formatting point there as critical: operational metrics carry no dollar signs, since they are quantities and not currency. A count is written 1,250, never $1,250, and a rate is written 95.0%.